**Q: My understanding is that putting just `iss` in `claims`, set to my issuer's URL, won't count as a real match on a Claude API federation rule. Is that so?**

That's right. A `FederationRuleMatch` object, which determines whether an incoming JWT (JSON Web Token) qualifies under a Claude API federation rule, needs at least one of `subject_prefix`, `claims` or `condition`. An `iss` entry in `claims` that equals the issuer's own `issuer_url` does not satisfy that requirement, because it narrows nothing. It falls in the same category as `audience` used alone or a wildcard-only `subject_prefix` like `*`, which are also insufficient. You need a non-wildcard `subject_prefix`, a `condition`, or `claims` content beyond that `iss` entry.